**Q: I enabled Windows-account sign-in for Microsoft 365, yet some users still see the account picker. Is that a bug? If I turn the setting off, will everyone be logged out?**

It is expected in some cases. With `microsoftAuthDefaultAccount` set to `enabled` in Claude Desktop on 3P (third-party deployments, version 2.26454.0 and later), users still get the picker in cases such as a failed silent sign-in or a guest or personal account. They also get it once they have disconnected Microsoft 365 on the device.

Confirm the prerequisites too: `microsoftAuthBroker` is not `disabled`, and the `tenantId` of the `microsoft365` entry in `managedMcpServers` is a tenant GUID, not `common`, `organizations` or `consumers`. As for your second question, turning the key off signs nobody out.